**Q: My coworker can use self-hosted Claude Managed Agents and I can't find it anywhere. Is my account broken?**

Probably not. Self-hosted Claude Managed Agents, the version where you run the server, its database, and the sandboxes yourself, isn't open by default, and access belongs to particular Claude Console organizations. If your coworker works in an organization that already has access and you're a member of it too, sign in to the Claude Console at https://platform.claude.com and switch to that organization. You may simply have a different organization selected.

If none of your organizations has access, the request goes through your Anthropic account team. Contact them and ask for self-hosted Claude Managed Agents.